The Shopify plugin's listing in the Claude marketplace states that Shopify supports five ways of selling: online, in person, B2B (business to business), on marketplaces, and internationally. It also names kinds of businesses that Shopify suits, namely print on demand businesses, sellers of digital products, online boutiques, dropshippers, and sellers who serve wholesale buyers.